**The cold-start interview command**

`/commercial-legal:cold-start-interview` is the first-run setup command of the Commercial Counsel plugin in Anthropic's claude-for-legal repository. It takes about ten minutes. Before running it, the user should have 5-10 recent signed agreements ready to share. The plugin's README adds that more is better and that 20 agreements give a clearer pattern.

```
/commercial-legal:cold-start-interview
```

The interview is the first step of the plugin's quick start.